`/legal-clinic:client-comms-log` is a command in the Claude for Law School Clinics plugin (`legal-clinic`, in Anthropic's anthropics/claude-for-legal GitHub repository). It produces the `log.md` files in the plugin's `client-comms/` folder and appends to them. Each `log.md` is the running record of client contacts for one case, covering incoming and outgoing communication.

```
/legal-clinic:client-comms-log
```